**SEP-2468's departure from RFC 9207 §2.4**

SEP-2468, a Model Context Protocol (MCP) proposal created on 2026-03-25, specifies how a client handles an `iss` (issuer) parameter from an authorization server that does not set `authorization_response_iss_parameter_supported` in its metadata. RFC 9207 §2.4 says clients SHOULD discard such responses but leaves the decision to local policy. SEP-2468 instead has the client compare the received `iss` with the expected issuer. Rejection on a mismatch remains unconditional.